An online bike shop's assistant checks stock with a function in the shop's backend and also searches the web. One Claude API response asks for the stock check in a `tool_use` block and includes a `server_tool_use` block, the call to a tool that Claude runs internally, with no result yet. The developer wonders what to send next.

After adding the response's `content` unchanged as an `assistant` message, reply with a user message made up only of `tool_result` blocks for the client tools, and keep the `tools` array the same:

```json
{
  "role": "user",
  "content": [
    {
      "type": "tool_result",
      "tool_use_id": "toolu_01A09q90qw90lq917835lq9",
      "content": "4 in stock"
    }
  ]
}
```

For a server tool that Claude called directly, the API runs it on that request, and the next response opens with its result block. Text after the results would end the turn early, and for such a call the request fails with a 400 error.